**Q: What do people actually use MCP resources for? Examples, please.**

Resources are the Model Context Protocol (MCP) primitive that your application code controls: the app chooses when to fetch the data and what to do with it. Three uses are common:

- **Autocomplete:** populating the options that your UI suggests.
- **File pickers:** fetching documents so that the picker has something to display.
- **Message context:** adding context to a message before it is sent to Claude.

The first two serve the interface, and the third enriches a conversation. In all three cases the app starts the fetch, which sets resources apart from tools, where Claude decides when to call, and from prompts, which the user triggers.